A finance analyst named Tomás is forecasting what his publishing firm will spend to run Claude on AWS. His spreadsheet has one assumption, the published rate for each unit of text the model processes, and he wonders whether anything else belongs in it.

According to Anthropic's description of the webinar "Tokenomics on AWS: Control and optimize your Claude spend," scheduled for October 21, 2026, that rate, the price per token, "is only part of what you pay to run Claude on AWS." The rest depends on setup. The description names three things that shape the final bill: the default models, the admin controls, and the way agents are built. It adds that the customer controls every one of them. Tomás therefore has three questions for his IT colleagues: which models are the defaults, which admin controls are in place, and how the firm's agents are built.